**Server-side tools during a replay of captured requests**

Server-side tools on the Claude API (web search, code execution and MCP connectors) run again on the API side when a captured request is replayed and the model calls them. The application's own tools behave differently: a replay does not run them, since the capture already holds their results. This distinction matters when replaying conversations to test preserved thinking, the check on models such as Claude Fable 5.1 that thinking blocks match their earlier history. Setting `tool_choice` to `none` prevents the calls.